**Q: Our Zoom Cobrowse session drops whenever the page gets refreshed. Is that a known problem, and what fixes it?**

It is one of three common issues listed in the co-browsing guide of the partner-built Zoom plugin, which is kept in the GitHub repository anthropics/knowledge-work-plugins. The guide's wording for it is "Session disconnects on page refresh", and its solution is to implement an auto-reconnection pattern. It refers readers to a separate Auto-Reconnection reference for that pattern.

The other two issues on the guide's list for the Zoom Cobrowse SDK have different fixes: a customer who can't see the PIN calls for checking the `pincode_updated` event handler, and an agent who sees sensitive data calls for verifying the `.pii-mask` class.